Sessions are stateful resources in Claude Managed Agents, the beta product where Claude works autonomously with built-in tools such as `bash` and `write`. Their transcripts persist until you delete them. This behavior is part of the product's data handling terms, next to its zero data retention (ZDR) status: not eligible, except for self-hosted Managed Agents under Legacy ZDR.